`ANTHROPIC_API_KEY` affects whether an `ant` CLI sign-in is used on the Claude API. When the variable is unset, the Claude SDK and the `ant` CLI both pick up the credentials from `ant auth login` automatically. When it is set, that automatic use does not apply. This holds when authenticating for Claude Managed Agents (beta), where CLI sign-in is the recommendation for local development.